**Q: The session sidebar in Claude Code Desktop is what I want for my own tool. Is that something only Anthropic's apps can do?**

It isn't limited to them. A session browser built on the Claude Agent SDK's session management functions, which list, read, rename, tag and fork stored conversations, follows the same pattern that sits behind the session sidebar in Claude Code Desktop and the VS Code extension. Those primitives work for any UI you put on top of the Agent SDK, whether it is a desktop app, an IDE extension or an internal chatbot. In Python you need `claude-agent-sdk` v0.1.51 or later to use them.